**I added `user_profile_id` to the JSON body of my `/v1/chat/completions` calls to Claude. Is that enough?** *We use the OpenAI SDK compatibility layer.*

It isn't. On `/v1/chat/completions`, the Claude API ignores `user_profile_id` in the request body, so those requests aren't attributed to your end customer. Send the customer's `uprof_` user profile ID in the `anthropic-user-profile-id` header instead.

That header is the same mechanism you use on Messages requests, and it is sent the same way on OpenAI SDK compatibility requests, token counting requests and Message Batches. A successful response won't reveal the mistake, because responses don't repeat the ID.